An administrator for a real-estate listing tool opens the Claude Console for a workspace on Claude Models on Google Cloud (Anthropic managed). She planned to choose a storage location and set one processing location for all keys, but the storage field is missing.

This is expected. Claude Platform data residency has two settings: workspace geo (where data is stored at rest and endpoint processing occurs) and inference geo (where the model runs). On Claude Models on Google Cloud (Anthropic managed), neither the workspace geo nor the workspace's inference geo settings can be configured. Every workspace uses `"us"` as its workspace geo, and the **Workspace geo** field doesn't appear in the Console.

To steer inference, her developers use the Messages API parameter instead, adding it to each `POST /v1/messages` call on a supported model such as Claude Sonnet 4.6:

```json
"inference_geo": "us"
```